The security review comes before the pilot in Anthropic's Claude Cowork deployment guide. The guide's reason is that Claude Cowork reads local files and connects to enterprise systems. It expects that an organization's security team will want to understand three things: the data boundaries, the connector permission model, and the auditability options. It also advises finishing the review before users are waiting on it.